Server-side context management on the Claude API includes context editing, the beta feature (header `context-management-2025-06-27`) that clears old tool results or thinking blocks before the prompt reaches Claude. On Claude models with preserved thinking, this server-side management never invalidates thinking blocks. Edits that the client makes are different: when an application alters earlier turns itself, the thinking blocks in every later assistant turn can be invalidated.